**Q: I spotted something called Funnel while browsing the Claude marketplace. What is it for?**

Funnel is a plugin in the Claude marketplace on claude.com, and its purpose is marketing analytics. Its listing sums it up in one line: "Cross-channel marketing analytics across 600+ connectors". Cross-channel means that the analysis spans several marketing platforms together, and the listing names examples such as Google Ads, TikTok Ads, Shopify and HubSpot. The marketplace page for Funnel has an "Add to Claude" link, a short description of the integration, three sample questions that a marketer might ask, and a list of 24 tools that the plugin provides.